**`CLAUDE_CODE_AUTO_MODE_SERVER` after February 16, 2027**

The `CLAUDE_CODE_AUTO_MODE_SERVER` variable set to `0` no longer stops review requests after Claude Code's built-in safety check ends on February 16, 2027. Claude Desktop sessions on Amazon Bedrock Mantle then ask the provider for the Auto mode review regardless. An organization that relies on the variable to stop Code sessions from sending session details to the provider should turn off **Allow Auto mode** (`autoModeEnabled`) before the check ends.